**`claude-opus-5-6` versus `claude-opus-4-8` as advisor**

`claude-opus-5-6` and `claude-opus-4-8` differ in what your application can see when either serves as the advisor model in Claude's advisor tool (beta). With `claude-opus-5-6`, the advice in the `advisor_tool_result` block is encrypted: the executor, the model carrying out the task, can read it, but your application cannot. With `claude-opus-4-8`, you can read the advice yourself. The executor and advisor must form a valid pair.